**I assume the security checks in Grok Build scan code once it's already live. Is that how it works?**

The timing is the other way around. According to the Claude Marketplace listing for the AI coding platform Grok Build, its review agents do their work before anything reaches production. The listing gives these agents two jobs: they check changes for vulnerabilities, and they suggest fixes. It also states the coverage, saying that the review agents check every change. The feature appears in the listing under the heading "Deploy secure code, every time", which is the listing's own phrasing for what the review agents are meant to achieve.